**Is client-side fallback the same on both Microsoft Foundry hosting options?**

*I heard Foundry supports Claude Fable models for the fallback middleware. We're on the Azure-hosted version, so we're fine, right?*

Not for Fable. Client-side fallback, the SDK middleware that retries a refused Messages API request on the models you list, has a separate model list for each Foundry hosting option. On Microsoft Foundry (hosted on Azure), it is in beta for five models only: Claude Opus 5.5, Claude Opus 5, Claude Sonnet 5.6, Claude Sonnet 5.5, and Claude Haiku 5.5.

What you heard is true of Microsoft Foundry (hosted on Anthropic). Its beta list of twelve adds Claude Opus 5.6, Claude Fable 5.2, Fable 5.1, Fable 5, Claude Mythos 5.2, Mythos 5.1, and Mythos 5.